Tunde's web shop runs as a set of containers that he starts with `docker compose`. Whenever Claude Code tries to bring them up for a test run, the command fails, so he has been starting them by hand.

He uses Claude Code's Bash sandboxing, which runs Claude's shell commands in a sandbox that restricts file writes and network hosts. For failing `docker` commands, the fix is the `sandbox.excludedCommands` list, which lets matching commands run unsandboxed. Tunde adds a pattern that covers only the commands he needs:

```
docker compose *
```

He also tells Claude to leave `cd` out of these commands, because `cd` can keep a command sandboxed.

Excluded commands can run with the same access to files and hosts that Tunde has himself, so the pattern should stay narrow.